Browsing her company's S3 bucket, a developer on a home-repair booking assistant notices that transcripts and summaries from five weeks ago are gone while older review cases remain. She suspects a faulty cleanup job.

The expiry is by design. In the Terraform setup file for an Enterprise Frontier Safeguards (EFS) customer-held bucket on Claude Platform, `transcripts_expiry_days` sets how many days pass before a transcript expires. Its default is 28, and it accepts whole numbers from 1 to 28. The default should stay unless Anthropic supplies another number.

Review summaries follow whichever is shorter, `transcripts_expiry_days` or `review_expiry_days`. With the defaults of 28 and 2555, a summary expires after 28 days. An expired transcript first turns into a noncurrent version, and that version expires 3 days later.